**Asking Claude for a five-column table of workflow steps**

To get a granular table of a recurring workflow, name the workflow, invite Claude to ask questions first, and list the columns you want:

```
Here is a workflow I repeat: [your workflow]

Ask me up to five questions about how I do it. Then break it down into steps. Be extremely specific and granular in your steps. Answer in a table: the step, its inputs, its process, its outputs, and how I would check that the step went right.
```

This wording comes from the lesson "Break a workflow down into steps" in Claude Academy's beta course AI Fluency for Scientists.